A coding-contest platform plans one agent that maintains its internal build scripts and another that runs on submissions from anonymous contestants. Remembering advice from self-hosted sandboxes, the architect draws one server with two environments.

That advice changes under self-hosted Claude Managed Agents, where you host the service as well as the sandboxes. The self-hosted sandboxes security model suggests a separate workspace and environment for each trust boundary. With self-hosted Managed Agents, each trust level needs its own deployment.

A deployment is one or more servers, their database, and your sandboxes. The platform therefore needs two complete sets: one for the internal maintenance agent and one for the contestant-facing agent. Adding a second server to the same database would not be enough, because several servers and their database still make a single deployment.